**Q: I assumed centrally managed connector sign-in in Claude was Enterprise-only because of the name. We're on Team. Are we out of luck? And is it still a beta?**

Despite the name, Enterprise-managed auth is available on both the Team and Enterprise plans of Claude, so your Team organization can use it. It lets an admin authorize a connector once for everyone. Its release status depends on which of its two options you pick. IdP-managed auth, where your identity provider signs users into the connector, is generally available. Claude-issued auth, where Claude itself signs the sign-in and no identity provider is needed, is in beta.